# How to Hand Back a Hill-Climbed Prompt That Two Models Will Share

These steps apply when `/claude-api hillclimb`, the workflow that repeatedly changes a Claude-powered app and re-runs a fixed eval, has tuned an artifact such as a system prompt that more than one model will use.

1. **Run the winner on the other model.** Failures depend on the model, so a gain measured on one does not carry over by default. Re-run the winning version once on each additional model before recommending it, and publish the numbers per model.

2. **Sort failures by model before stating any gap.** If the loop compared models, look for a failure mode that only one of them triggers. A tool-calling convention that the harness (the code that runs the cases) rejects from one model is an example. That is a harness bug confounding the comparison, and it says nothing about capability. Give the gap twice, once including those attempts and once excluding them.

3. **Label every applied change.** Copy its one-sentence "why" from that round's `change.md`. Mark it `[REQUIRED]` when it repairs something broken, such as a parameter that errors on the target model. Mark it `[TUNE]` when it is a judgment call that raised the score and that the owner could reasonably turn down. The labels let the diff be accepted piece by piece.

4. **Settle what gets committed.** If the eval and flow directory are still uncommitted, present three options with up-to-date file and size counts: commit the eval, commit the eval with its transcripts, or commit neither. Recommend committing the eval, since it lets the team re-baseline on the next model without building the eval again.